Some retrieval applications look up documents during the conversation through a custom tool, while others have fetched the passages before the request is sent. The Claude Messages API serves both designs with one content block. Material found by a tool travels back inside the tool result, and pre-fetched or cached material is placed straight into the user message. In either case the block type is `search_result`, and Claude cites it automatically once citations are enabled on it.